**Questions and answers: TLS interception and the MCP tunnel images (Claude Enterprise)**

*What images make up the tunnel stack?*
There are two. `tunnel-client` is the tunnel client. `tunnel-gateway` does two jobs, running both the setup component and `mcp-proxy`, the stack's own proxy. Neither should be confused with your network's HTTP forward proxy, which the setup component and the tunnel client can use to reach Anthropic.

*Our forward proxy intercepts TLS. Why not put its certificate authority (CA) into everything?*
An image needs to trust that CA only if its connections are inspected, and the same trust is what lets the forward proxy read tokens. Build no more images than your inspection choice calls for.

*We exempted the tunnel client from inspection. What do we build?*
That depends on how the install gets its certificates. With a setup token, add the CA to `tunnel-gateway` alone. With your own certificates and no setup token, nothing has to be built, and you can go straight to configuring the forward proxy.

*And if every connection is inspected?*
An install with a setup token then needs the CA in both `tunnel-gateway` and `tunnel-client`. An install that brings its own certificates and has no setup token needs it in `tunnel-client` only. Choose full inspection only if you trust the forward proxy with both the setup token and the connect token.

*Our setup token was revoked long ago. Do we count as an install with no setup token?*
Not if the setup component created the running install's CA. In that case, keep following the answers for an install with a setup token, revoked or not, because a later setup run can fail without the forward proxy's CA.